A podcast production service is moving its show-notes agent from Claude Sonnet 5.5 to Claude Sonnet 5.6 and may try an Opus model for harder episodes. The developer keeps a table of fixed per-request overhead and wants to know how much it shifts.

The entry to update is the tool use system prompt, which the Claude API includes automatically when a request has `tools`, and which counts toward the request's cost. With `tool_choice` set to `auto` or `none` and at least one tool provided, the sizes are:

| Model | Tokens |
| --- | --- |
| Claude Opus 5.6 | 285 |
| Claude Sonnet 5.6 | 285 |
| Claude Opus 5.5 | 286 |
| Claude Sonnet 5.5 | 286 |

Going from Sonnet 5.5 to Sonnet 5.6 removes a single token from this prompt, and Opus matches Sonnet at each of these versions. Tool definitions and tool call blocks are counted separately.